A Mac without Apple silicon, or one running a macOS version older than 26.5, can reach Claude Duet through the web at claude.ai/duet but falls short of what the desktop app needs. Hardware is not the only check before installing that app, Claude Duet for Mac. It also calls for a country where Claude Duet is available and a supported plan: Pro, Max, Ultra, Team, or Enterprise in the private beta. Team and Enterprise members additionally need their organization to have Claude Duet switched on.